While testing a property manager's Claude agent, developer Oleg sees the server refuse a call to his maintenance-ticket tool. He worries that the agent will hang unless he replies, and he considers running the tool anyway or sending back his own error message.

Neither is called for. The tool is a custom tool (`tools.custom`) of the Anthropic Terraform provider's `anthropic_beta_bedrock_agent` resource, a Managed Agents agent on Amazon Bedrock. The server evaluates its permission policy for each call and reports the decision in `evaluated_permission` on the `agent.custom_tool_use` event.

When the decision is deny, the client does not run the tool. The server closes the call with an error result itself, and the agent continues. Any result that the client sends for that id has no effect, so Oleg's code skips the tool and sends no `user.custom_tool_result`.